**An error instead of silently dropped work**

When a Claude Code workflow script hands over a list of more than 4,096 items in one call, it gets an error rather than a truncated result. A quiet cap would discard part of the workload without the script ever knowing, so the runtime refuses the list outright. A second guard stops scripts that loop without end: a run may spawn a subagent no more than 1,000 times. The first limit applies to each `parallel()` or `pipeline()` call in a dynamic workflow, and the second counts `agent()` calls across the whole run.